**Delete RBAC Group (Claude organization API)**

`DELETE /v1/organizations/rbac_groups/{rbac_group_id}` is the Delete RBAC Group endpoint of the Claude platform's organization API. It deletes the RBAC Group, a group of Users in a Claude Enterprise tenant, named by `rbac_group_id`. Groups provisioned by an identity provider have source type `"scim"`, and such a group cannot be deleted via the API while a directory is connected.

```
DELETE /v1/organizations/rbac_groups/{rbac_group_id}
```